**Q: It looks like `Anthropic::APIRequest` is a plain class on purpose, not a `Data.define`. Is that a tooling decision?**

Yes. Public value objects in the Anthropic Ruby SDK, such as `Anthropic::APIRequest` and `Anthropic::APIResponse`, are plain classes with explicit readers. Those readers are declared in all three places the gem describes its code: the Ruby in `lib/`, the Sorbet signatures in `rbi/` and the RBS signatures in `sig/`. `Data.define` and `Struct` synthesize their members, and the repository's CLAUDE.md explains that language servers (LSPs) and both type checkers, Sorbet and Steep, can't see synthesized members. That is the stated reason for avoiding those two constructs for public value objects.